# Decision guide: where can a Claude Tag routine deliver its output?

Before you create a routine (a standing job that Claude Tag runs in Slack), decide who should read its results. Standing work is visible to the channel, and the place where you set a job up limits where it can post.

| Job's home | Destination | Result |
|---|---|---|
| A channel | That same channel | Allowed |
| A public channel | Another public channel you name, in the same workspace, with Claude added | Allowed, labeled with the originating channel |
| A public channel | A public channel Claude hasn't been added to | Not allowed |
| A private channel | Another channel, even a public one | Not allowed |
| A channel | A different private or externally shared channel | Not allowed |
| A channel | A DM or group DM | Not allowed |
| A group DM | That group DM | The only destination |

**Several public channels are involved.** Create the job in a public channel, add Claude to the target channel, and name the target in your request.

**A small group should read it in their group DM.** Set the routine up inside that group DM, because a channel job can't send output there.

**One person should get a direct message.** Claude doesn't message people directly from a channel job. One exception exists: whoever set up the routine receives a completion or failure notice, provided their Slack account is connected to their Claude account.

**An existing routine needs different work.** Have Claude stop it, then create a replacement from the channel where the results should appear.